**Q: I assumed `--check` and `--index` work with either hill-climb report script. Can I pass them to `build-report-lite.mjs`?**

Both flags belong to the full viewer, `build-report.mjs`. In `/claude-api hillclimb`, three report capabilities are full-viewer features:

1. `build-report.mjs <flow> --check` flags common trace-format mistakes without rendering.
2. `build-report.mjs --index .claude/hillclimb/` writes an `index.html` linking every child flow's report when several flows run in parallel.
3. A run directory of a different shape can be rendered through a small adapter handed to `render()`.

The lite builder is the fallback for when the full viewer isn't on disk. It gives you a summary table, per-case rows with the primary metric per round, links to trace files and `trajectory/scores.tsv`.